A birdwatching app's developer has an empty `Program.cs` and a plan to send Claude a field-guide blurb request for every species as one job. He wants the top of the file settled before writing any logic.

The Message Batches API fits that job, and C# code for it opens with three Anthropic SDK namespaces: `Anthropic`, `Anthropic.Models.Messages` and the batch-specific `Anthropic.Models.Messages.Batches`. A full program that submits, polls and prints also imports `System`, `System.Linq` and `System.Threading.Tasks`. The client is then created in a single line:

```csharp
using System;
using System.Linq;
using System.Threading.Tasks;
using Anthropic;
using Anthropic.Models.Messages;
using Anthropic.Models.Messages.Batches;

AnthropicClient client = new();
```

The `System` imports serve the rest of the program: `Console` and `TimeSpan`, the LINQ calls `Select` and `OfType` that filter content blocks, and `Task.Delay` for pausing between status checks. From there, the batch methods `Create`, `Retrieve` and `ResultsStreaming` are all reached through `client.Messages.Batches`.